A million tokens read from the prompt cache for $0.20, against $4.00 for a million uncached input tokens, works out to a 0.05x ratio. Output under the same price list runs $20.00 per million tokens. These are the list prices for Claude Opus 5.5 (`claude-opus-5-5`) on the Claude API. The 0.05x cache-read ratio should not be carried over to other Claude models, because the multiplier varies from model to model.